**Passed; no approval from Claude** is one of the titles that the Claude Approvals check can show on a GitHub pull request. It means the check passed, but Claude did not post an approving review. If GitHub requires an approval before merging, ask a person for one. Causes to check include a policy rule that says `claude: comments`, and a changed file that has no rule or is a symlink, a submodule pointer or a `.gitattributes` file. Another cause is that `claude[bot]` opened the pull request while the Claude Approvals GitHub App was not installed and linked.